Deciding whether a source is recent or a deadline has passed depends on the current date, which the agents in a Claude Managed Agents (beta) dynamic workflow run are unaware of. The workflow can fill the gap without `bash`, because at present it is able to read a UTC clock, a behavior that the API does not guarantee. To have the agent write a workflow that does this, add one sentence to its `system` prompt:

```text
Take the current time inside the workflow and give the date and time to every agent.
```